The Mollie MCP server, which presents the Mollie API as tools for AI agents, also has a search function. Its Claude marketplace listing says that it instantly searches two bodies of material, Mollie's documentation and Mollie's support library, "for accurate answers on demand." The listing places this search alongside the server's handling of payments, subscriptions and account data.